**Organization policy and Claude Code Remote Control**

Remote Control lets claude.ai/code or the Claude mobile app drive a Claude Code session that runs on your own machine. An organization's policy can allow or forbid the feature, and two messages describe different problems with that policy.

The first is "Remote Control was turned off by your organization's policy". It appears when the policy stops allowing Remote Control while a session is already connected, and Claude Code disconnects it. The outcome depends on how Remote Control was started. A session that used `/remote-control`, `claude --remote-control` or auto-connect (connecting automatically at session start) carries on without Remote Control, and Claude Code archives it at claude.ai. A server started with `claude remote-control` stops, archives the sessions it was serving, and exits. In both cases the sessions can be found among the archived sessions at claude.ai/code.

Nothing reconnects automatically when the organization allows the feature again. You run `/remote-control` in the session or `claude remote-control` in the shell. Either attempt can still fail with `Remote Control is disabled by your organization's policy` until Claude Code on that machine has fetched the changed policy, which an open session does about once an hour.

The second message is "Couldn't verify your organization's policy for remote control". Here the policy is unknown: Claude Code couldn't fetch it and has no saved copy on the machine. Remote Control stays off until Claude Code can confirm that the organization allows it. The usual causes are starting Claude Code offline, starting it before a VPN connects, or a proxy that interferes with the request. On a slow connection the message can also show while the first request is still in flight.